A museum audio-guide company has 2,000 question-and-answer test cases for its Claude API assistant. A script found no broken rows and a sample of forty looked mostly fine, but the team wants every item examined without weeks of reading.

Tier 3 of an eval case-set audit fits: a per-case LLM auditor, intended for sets beyond a few hundred items. The team makes one isolated model call per case with a tight audit prompt, collects a structured verdict from each call, and aggregates the verdicts. The cost is roughly N cheap-model calls for N cases, so about 2,000 calls here. Whoever runs it should estimate the amount and ask the eval's owner first, with an explicit offer such as "I can run a per-case auditor over all N cases, ~$X. Want me to?"